Most clients had nothing to do after Anthropic's certificate notice of December 18, 2026, but a quick audit identifies the exceptions. If certificates are pinned, review the pins. If a client or proxy runs TLS (Transport Layer Security) 1.2 and lacks P-384, turn on P-384 or, preferably, TLS 1.3 without waiting. The notice concerned claude.ai, the Claude Console, and the Claude API, whose TLS certificates were changing to P-384 keys.